**Q: I was about to write a big switch that rebuilds each of Claude's reply blocks by hand before appending the turn to history. It's a C# chat with the compaction beta on. Is there less tedious code?**

One statement covers it. Wrap each response block's JSON in a `BetaContentBlockParam`, collect the results, and add them to `messages` as an assistant turn:

```csharp
using System.Linq;
using Anthropic.Models.Beta.Messages;

messages.Add(new BetaAssistantMessageParam
{
    Content = resp.Content.Select(b => new BetaContentBlockParam(b.Json)).ToList()
});
```

`resp` is the `BetaMessage` from `client.Beta.Messages.Create`, and `System.Linq` supplies `Select` and `ToList`. The JSON round trip leaves thinking blocks and compaction blocks intact for the next request. The wrapping step is needed because the Anthropic C# SDK has no `.ToParam()` and won't accept a response block where a param block is expected.